The Candid connector can be enabled by an individual user from Claude's settings. It is in beta, is available to paid Claude plan users, and gives Claude access to Candid's database of nonprofits and foundations. The individual setup has four steps:

1. Navigate to Settings > Connectors.
2. Select Browse connectors.
3. Search for Candid and select it.
4. Follow the instructions to enable it.